**Why "$0.00" is the wrong fallback**

Kwame wrote a small program for a newsroom that prints spending above the message box in Claude Desktop on third-party (3P). When no figure arrived, it printed "$0.00", and editors assumed their sessions were free.

His program is the status line program, set in `sessionStatusLine` (version 4.4212.0 or later). A field with no value is left out of its JSON input, and a missing `cost` should not be shown as $0. There are three causes to check:

- `inferenceModelPricingEnabled` is off.
- The session has no priced estimate yet, such as before Claude Desktop records the first turn's cost, or when the session has used only models with no price.
- Claude Desktop couldn't read its usage ledger, the local record of these estimates.

Kwame changes the program to print nothing when `cost` is absent, so no line shows.